Testing against a mock server, a developer at a coworking chain noticed something odd. His Go code creates a front-desk agent per building with `client.Beta.Agents.New()`. A 429 response was retried, yet a 500 came straight back as an error, even with `x-should-retry: true` on the response. `client.Messages.New()` had retried both.

This is deliberate. For some create methods, including this one in the client's `Beta` namespace, the Anthropic Go SDK retries in only two cases: the API returns 429 Too Many Requests, or the SDK can't connect and so never sends the request. In both, the API hasn't processed the request, so a retry can't produce a second resource.

Every other error is returned without a retry, whatever the `x-should-retry` header says. After a server error, or a drop or timeout once the request was sent, check whether the agent exists before calling again.